**Questions and answers on scaffolds in the `k12-lesson-differentiation` skill**

These answers describe the social studies guidance in Anthropic's `k12-lesson-differentiation` skill, which adapts a lesson for below, at and above proficiency-level students.

**Is the purpose of a scaffold to remove difficulty?**
No. Rule R4, on below-level scaffolds, says: "The goal is to preserve productive struggle, not eliminate it." Scaffolds are meant to support thinking without revealing answers or collapsing the historical or civic reasoning required by the standard.

**How can a real scaffold be told from a false one?**
Ask who does the disciplinary thinking. When the student still does it, the support qualifies. When the support does it on the student's behalf, it is not a scaffold.

**Are word banks only for struggling students?**
They are not. Rule R8, which treats vocabulary as a UDL default across all tiers, puts word banks on Below, At and Above alike. Their content is discipline-specific vocabulary, and they are not for choosing the argument or the answer.

**Does grade level decide which organizer a student gets?**
The skill instructs Claude to choose the primary scaffold by disciplinary thinking type and not by grade level.

**Which scaffold suits an economics lesson on trade-offs?**
Economic decision-making and trade-offs are paired with a cost-benefit or scarcity organizer.

**What about lessons on viewpoints or comparison?**
Work on multiple perspectives or point of view uses a two-column perspective organizer. Comparative or synthesis thinking uses a T-chart or an evidence synthesis matrix.

**What happens when a task fits two of these categories?**
A lesson might ask students to weigh trade-offs and also examine competing points of view. The instruction in such cases is to select the scaffold for the harder lift for below-level students.